Fallback credit, which lowers the cost of retrying a refused Claude request on another model, is in beta on every platform that offers it: the Claude API, Amazon Bedrock, Amazon Bedrock (bedrock-runtime), Claude Platform on AWS, Claude Models on Google Cloud (Anthropic managed), Claude Models on Google Cloud (Google managed) and Microsoft Foundry. The credit travels as a token that comes with the refusal. On Amazon Bedrock and on Claude Models on Google Cloud (Google managed), there are no workspaces, and the token is bound to your caller identity.